**Go/no-go checklist: first request from a portal-created staff organization**

Run this check when your company offers Enterprise Frontier Safeguards (EFS, beta) to its customers and has just created an internal organization, the separate organization for staff use of Claude, in the Verification Portal. Any "no" holds traffic.

**Gate 1: retention.** This gate applies if the portal said it copies zero data retention (ZDR) to the new organization.

1. In the Claude Console, switch to the internal organization.
2. Open the Data retention page, https://platform.claude.com/data-controls/retention, and reload it.
3. Read the value under **Policy for new workspaces**.

| Value shown | Meaning | Call |
|---|---|---|
| **Legacy ZDR** | Legacy zero data retention is on | Go |
| **Anthropic managed** | It isn't on yet | No-go |

The reason for the hold is that requests sent from this organization before Legacy ZDR is on are retained. Only the new organization is involved; your other organizations aren't affected while you wait. If Legacy ZDR doesn't turn on, raise it with your Anthropic account team.

**Gate 2: funding.** Does the organization have credits or a contract of its own? An internal organization created in the portal can't send requests without one of the two.

**Gate 3: inference location.** This gate applies only if your company uses US-only inference. Go through the organization's workspaces one by one and confirm that each has the setting before it sends anything.

Record who checked each gate, and repeat gate 3 for the new workspace where you set up EFS.